The usage-reporting guide in the Zoom plugin for Claude (partner-built, in Anthropic's knowledge-work-plugins repository) lists four Zoom report types. Daily usage gives meetings per day and minutes used. Meeting details gives the participant list with join and leave times. Webinar reports hold attendee, Q&A and poll data. Billing reports show usage for billing purposes. The guide's full title is "Usage Reporting & Analytics".